Every time her team's deployed app misbehaves, Hannah loses an afternoon. She scrolls through CloudWatch logs looking for error messages, picks apart error details and stack traces, tries to work out why the code behaves differently in production, then fixes the problem and redeploys. Last week the only clue was one cryptic line, "The provided model identifier is invalid", buried in pages of log output.

That routine is the manual approach that automated debugging with Claude replaces. It is time-consuming precisely when messages are cryptic and the logs are extensive. Hannah can instead create a GitHub Action that runs automatically every day and delegates the process to Claude. The AWS CLI fetches the last 24 hours of CloudWatch logs, Claude reduces them to unique errors and attempts a fix for each, and the workflow opens a pull request that she reads before merging.